An IT lead at a school district inherits a risk list whose progress column holds entries such as "sort of done", "living with it" and "ask Dana". He wants a short, fixed vocabulary so that the list can be read at a glance. The risk-assessment skill in Anthropic's Operations plugin provides one in its risk register, the record that it keeps for each risk. The register's Status field takes one of four values: Open, Mitigated, Accepted or Closed.

He can replace each free-text note with one of those four words. Status is the last of the register's seven fields, after Description, Likelihood, Impact, Risk Level, Mitigation and Owner. The name "Dana" belongs in Owner, the field for who is responsible for managing the risk, and any steps taken to reduce likelihood or impact belong in Mitigation.